**Q: I just started using the Small Business plugin to hire a technician. Will Claude send applicants generic HR emails on my behalf?**

It is set up to avoid that. The hiring-screener skill in Anthropic's Small Business plugin (GitHub repository anthropics/knowledge-work-plugins) includes a candidate communications reference with three ground rules: everyone who applied hears back, each message is drafted in the owner's voice, and nothing is sent without the owner's approval.

Before drafting, the skill tells Claude to read the shared voice profile so that the emails sound like you. Its reasoning is that a hiring email written like a corporate HR department's, when it comes from a four-truck company, reads as fake, and candidates notice.